A marketing lead at a furniture retailer is asked on Monday morning how last week's WhatsApp promotion went and how the automated replies are currently set up. The answers are spread across chat threads, tags and settings screens. Because the company manages WhatsApp Business through LetsBot, the LetsBot connector from the Claude marketplace fits the job. It gives Claude access to the user's own LetsBot data in six areas: contacts, conversations, messages, labels, bot settings and campaigns. Claude can read that data, act on it, and turn it into reports. The marketing lead can therefore ask Claude for a report drawn from the campaign and conversation data, while the same connection also allows Claude to act on that data rather than only view it.